The activity log in the build plan for Canopy, a JIRA-like app specified in Anthropic's archived riv2025-long-horizon-coding-agent-demo repository, stores one entry per action on an issue. An entry names the acting user and the action, such as "status_changed", and has a timestamp. It can also hold the changed `field` with `fromValue` and `toValue`. The same plan defines saved filters, which hold a JQL-like `query`, can be visible to all users (`isShared`) or marked `isFavorite`, and have a null `projectId` when global.